An IT repair shop sells cables and adapters all day and books only a few advisory sessions a month, so its owner assumes the hardware deserves all the promotion. The content-strategy skill in Anthropic's Small Business plugin flags this as ignoring low-velocity, high-margin products, meaning items that sell slowly but keep a large share of their price as profit. A low-volume service like consulting might bring in less total revenue than a cheap commodity product and still be far more profitable, and chasing volume winners puts busy-work ahead of profit. The skill tells Claude to ask which brings in the most profit per unit and to apply margins to revenue. In its example, service packages at 70% margin × USD 500 give USD 350 profit, while widget bundles at 20% margin × USD 2000 give USD 400, a much closer result than revenue suggests.